An administrator signs a member out at 14:00, and the audit log export later shows that member signing in at 14:03. A sign-in already under way has up to 5 minutes after the request to complete, so the fix is a second request. The Activity Feed can reveal the same thing. Had the member been signing in to an app such as Claude Code, neither record would show it, and the administrator should resend once 5 minutes have passed. The request in question is the Claude Enterprise Admin API's beta `POST /v1/organizations/users/{user_id}/sign_out`.